**A lost reply blocks the retry**

A field-service app for elevator technicians loses signal in a shaft. The request reached the server and completed, but the reply never arrived. The app resends the same turn and receives a 400 error.

With message threads (Messages API beta, header `message-threads-2026-08-12`), each turn names the response it follows:

```json
"thread": {"type": "continue", "previous_message_id": "<previous id>"}
```

A given response `id` can be continued one time only. The first attempt used it up, so the second gets `error_code` `thread_already_continued`.

The fix depends on what the client holds. If it has the thread's latest response and simply sent a stale `id`, it should continue from the latest one. The technician's app never received that response, so it must replay: send the full conversation, with `system` and `tools`, in a new request with `"thread": {"type": "create"}`.